Wen is building an internal form through which administrators at a game studio register company buckets with Anthropic. He needs to decide which inputs get a required asterisk.

The form wraps Create External Storage, the beta Claude API endpoint `POST /v1/organizations/external_storage` (header `anthropic-beta: efs-2026-10-01`), which registers a bucket in the organization's own cloud account. Its body has three top-level parameters:

- `provider_config` is required. It describes either an Amazon S3 bucket (`type: "aws"`) or a Google Cloud Storage bucket (`type: "gcp"`).
- `display_name` is optional and gives the storage a human-friendly name.
- `user_profile_id` is optional and binds the storage to a user profile, a choice that can't be changed later.

The smallest valid body therefore holds only `provider_config`:

```json
{
  "provider_config": {
    "type": "aws",
    "account_id": "111122223333",
    "bucket_name": "studio-claude-output",
    "region": "us-east-1"
  }
}
```

Wen's provider dropdown needs exactly two entries, `aws` and `gcp`.